**Calling Get Current Organization with curl**

Get Current Organization, the Claude API endpoint at `GET /v1/organizations/me`, can be called from a shell with curl. The command below targets `https://api.anthropic.com/v1/organizations/me` and sets two headers. The first is `anthropic-version` with the value `2026-10-21`. The second is `Authorization`, which passes the API key as a Bearer token read from the `ANTHROPIC_API_KEY` environment variable.

```bash
curl https://api.anthropic.com/v1/organizations/me \
    -H 'anthropic-version: 2026-10-21' \
    -H "Authorization: Bearer $ANTHROPIC_API_KEY"
```